**New messages with an unchanged `updated_at`**

An unchanged `updated_at` does not always mean a remote session has no new messages, and periodic re-reading is needed. This applies to products whose sessions the Compliance API delivers as the messages of the user's chat through `GET /v1/compliance/apps/sessions/remote/{claude_remote_session_id}/messages`. In that form, a voice call appears only as far as it was saved to the chat, a task or reaction from outside the chat can occupy an entry, and text the user was never shown is omitted. Check `content_unavailable` and `truncated` for such gaps.